A tutoring app runs on `claude-sonnet-5-5`. Its developer wants `claude-opus-4-8` to help plan lessons and hopes to display that model's suggestions on a teacher dashboard.

The Claude API's advisor tool (beta `advisor-tool-2026-03-01`) lets the request's model, the executor, consult an advisor model named in the tool definition. Two limits affect this plan. First, a `claude-sonnet-5-5` executor returns a 400 with Claude Opus 4.8, Opus 4.7, Opus 4.6, Sonnet 5 or Sonnet 4.6 as advisor. It accepts `claude-mythos-5-2`, `claude-fable-5-2`, `claude-mythos-5-1`, `claude-fable-5-1`, `claude-mythos-5`, `claude-fable-5`, `claude-opus-5-6`, `claude-sonnet-5-6`, `claude-opus-5-5`, `claude-opus-5`, or `claude-sonnet-5-5`.

Second, every one of those accepted advisors returns `advisor_redacted_result`, the encrypted form of the advice, which the developer can replay but cannot read. Lesson planning with an advisor works on `claude-sonnet-5-5`, but the dashboard cannot show the advice text.

```json
{"type": "advisor_20260301", "name": "advisor", "model": "claude-opus-5-5"}
```